Claude Academy sign-in is a quick, one-time authorization, because Academy lives at its own web address, separate from Claude. The learner clicks "Sign in", is sent to claude.ai to approve, and then lands back on Academy. The learner's Academy identity is simply their Claude account, with nothing separate to manage. Anyone who doesn't have a Claude account yet has to create one at claude.ai before signing in.